"Can the assistant see what we've already built, or do I have to describe every screen to it?" asks Hana, a product manager at a language-learning company. She needs a new onboarding sequence that matches the existing screens, plus small fixes to two old ones.

With the Wonder plugin from the Claude marketplace, she would not have to describe them. Wonder is a design canvas on which every design is real code, and Wonder MCP is the connection that links Claude directly to the user's canvas. Once connected, Claude can do three kinds of work there. It can inspect existing designs, components, variables and documentation. It can create new screens and flows. It can also edit designs in place. Hana's onboarding sequence falls under creating a flow, her two fixes are in-place edits, and inspection gives Claude access to the material that her team already has on the canvas.